**Fetching or deleting a Zoom transcript**

Anyone looking for transcript calls in the Zoom Meetings API will find them among the Cloud Recording operations. Deleting a meeting or webinar transcript is `DELETE /meetings/{meetingId}/transcript`, with operation ID `DeleteMeetingTranscript`. Getting a meeting transcript is `GET /meetings/{meetingId}/transcript`, with operation ID `GetMeetingTranscript`. This grouping comes from `meetings.md`, the endpoint inventory in the partner-built Zoom plugin in Anthropic's anthropics/knowledge-work-plugins repository.